Mei is a student building her first browser video project, and she keeps calling methods on the wrong object. She wants a simple way to know where any given call belongs.

The singleton hierarchy guide in the Zoom plugin, part of Anthropic's knowledge-work-plugins repository, arranges the Zoom Video SDK for Web into numbered levels, each with its own job.

Level 0 is used before the SDK is initialized, to check compatibility, as with `ZoomVideo.checkSystemRequirements()`. Level 1 is the client, which handles the session lifecycle and hands out other clients, for example `client.join(...)` and `client.getChatClient()`. Level 2 has two halves: media operations on the Stream, such as `stream.startVideo()` and `stream.attachVideo()`, and feature-specific operations on clients, such as `chatClient.send(...)`. Level 3 holds participant information, including `user.bVideoOn` and `user.displayName`.